A new function, updated project files, written tests and a test-suite run to confirm the result: Claude Code can deliver all of these after the short prompt `Implement the plan`. Two earlier prompts make that possible. The first, `Read the math.py and document.py files`, supplies context. The second, `Plan to implement document_path_to_markdown tool:`, asks for planning rather than implementation and lists numbered requirements: create the function, add documentation, register the tool with the MCP server and add tests. The sequence is a typical example of Claude Code's read, plan and implement workflow for adding a feature.